# How much prompt text fits in one Claude API span

Many observability platforms and proxies limit requests to 1 MB, and a 200k-token context window of English text fits into 0.75 MB. For OpenTelemetry tracing of the Claude API, 0.75 MB is the default content limit for each span when the mode is Full content, which records prompts and responses. The figure can differ for a destination whose **Provider** is a partner platform, because the Console then picks a limit that this platform accepts.